**`invalid_grant` after an early workspace archive**

`invalid_grant` is the response to refreshes when a Linked billing app's earlier default workspace was archived too soon and no new default workspace has been chosen. Stop refreshing that workspace's customers at once, because after a new default is chosen, a refresh ends the customer's connection. Customers without a refresh token fare differently: their access token stops working within a few minutes, and they stay linked once a new workspace is chosen. The default workspace runs requests made with customers' own tokens in this Claude Platform OAuth beta feature.